**Self-test: context tracking for agents on the Claude API**

Answer each question, then compare. "Context window" means all the text a model can reference while producing a response, including that response.

**1. Which models track their remaining window, and how do they learn its size?**
Only Claude Sonnet 4.5 and Claude Haiku 4.5 have this ability, called context awareness. Every request's system prompt receives `<budget:token_budget>200000</budget:token_budget>` from the API, matching the 200k-token window of both models. The developer never writes the tag. (Claude Sonnet 4.5 is retired on Anthropic-operated platforms; partner-operated platforms set their own schedules.)

**2. Interpret this tag and say when it appears.**

```xml
<system_warning>Token usage: 35000/200000; 165000 remaining</system_warning>
```

Of 200000 tokens, 35000 are used and 165000 are free. The API injects such an update after each tool call on those two models and on no others. Developers do not send it.

**3. True or false: these figures cover text only.**
False. Image tokens are part of the budgets that Claude Sonnet 4.5 and Claude Haiku 4.5 are given.

**4. Name the context editing strategy for each need: old tool results pile up in an agentic workflow; thinking blocks from earlier turns need managing.**
Tool result clearing answers the first, and thinking block clearing answers the second. Context editing serves needs more specialized than those met by server-side compaction, the beta feature that summarizes earlier conversation.

**5. An agent's work will run over multiple sessions. What should its state artifacts be designed for?**
Fast context recovery at the start of each new session. The memory tool's multisession pattern is a concrete approach to follow.